# The Three Elicitation Response Actions in MCP

In the Model Context Protocol (MCP) specification, version 2026-07-28, elicitation is the mechanism by which a server asks a user for more information through the client. It has two modes. In form mode the server requests structured data described by a JSON schema. In URL mode the server sends the user to an external URL for a sensitive interaction; this mode arrived in the `2025-11-25` specification and may change in later revisions.

Whichever mode was used, the client reports what the user did through an `action` field with one of three values: `"accept"`, `"decline"` or `"cancel"`. Having three values, rather than a yes-or-no flag, keeps different user behaviors clearly apart.

**Accept.** The user explicitly approved and submitted, for instance by clicking "Submit", "OK" or "Confirm". A form mode response puts the submitted values, matching the requested schema, in `content`:

```json
{
  "action": "accept",
  "content": {
    "propertyName": "value",
    "anotherProperty": 42
  }
}
```

A URL mode accept leaves `content` out:

```json
{
  "action": "accept"
}
```

**Decline.** The user explicitly turned the request down, for instance with a "Reject", "Decline" or "No" button. The `content` field is typically omitted.

**Cancel.** The request was dismissed with no explicit choice made. Closing the dialog, clicking outside it, pressing Escape and a browser that failed to load all belong here. As with decline, `content` is typically omitted.

| `action` | What the user did | `content` |
| - | - | - |
| `"accept"` | Approved and submitted | Present in form mode, omitted in URL mode |
| `"decline"` | Said no explicitly | Typically omitted |
| `"cancel"` | Dismissed without choosing | Typically omitted |